**What does "Ready" mean for MCP tunnel pods?** *Two new pods show Ready after I rolled out a replacement connect token, but one old pod is still listed. Helm install, Claude Enterprise. Can I move on?*

Not yet. On a Helm install of a Claude Enterprise MCP tunnel, a pod that reports Ready is connected to Anthropic, so your two new pods are connected. The rollout of a new connect token is finished only when two conditions both hold: no old pod is left, and each new pod is Ready. Wait for that remaining old pod to disappear before you continue with the leak response. The same wait applies whether you switched `tunnel.connectTokenSecret` to a new Secret or changed `tunnel.tokenVersion` because a secrets tool writes your token.